`efs`, short for Enterprise Frontier Safeguards, is one of the keys in the `programs` field of a Claude Platform user profile, the record that identifies one end customer's traffic. `cyber` is another. The field has one key per Anthropic program, and each user profile carries the full set of keys regardless of which programs apply to it. In the C# and Go SDKs the same names are capitalized: the field is `Programs`, and these two keys are `Efs` and `Cyber`.